**Worked example: classifying a product catalog on the Claude Platform**

An e-commerce company wants Claude to classify its catalog overnight, a case Anthropic uses in its August 2026 cost guidance. Suppose, for this exercise, that every request includes the same reference document describing the company's categories. Four Claude Platform features apply.

**Separate the usage.** The engineers place the job in its own workspace. Workspaces in the Claude Console separate API usage by product, team, or environment, and a workspace gets its own line in cost and usage reporting. The catalog job's spend can therefore be read apart from the company's other applications.

**Move it to batch.** Nobody needs the classifications until morning. Batch processing runs jobs that don't need an immediate answer at half price, and Anthropic recommends moving anything that can wait.

**Cache the repeated content.** Prompt caching stores content that gets reused across requests, sparing the model from reprocessing it each time. The category document goes out with every call, which is the condition under which Anthropic recommends turning caching on. Cache hits are billed at a fraction of the normal input rate, at a price that differs by model. Batch discounts stack with caching, so the company does not have to pick one of the two.

**Set effort per call.** The effort parameter controls how much reasoning the model does on a given call. Anthropic recommends dialing it down for routing and extraction and turning it up for the final recommendation, so that peak rates are paid only on calls that need them. Here, calls that extract product attributes would run at lower effort, and a closing call that recommends category changes would run at higher effort.